**I kept waiting for the Reviewer to chime in after Claude's answer and nothing happened. In the old Claude Science app it always kicked in automatically. Is it broken?**

It isn't broken; the behavior changed when Claude Science moved into Claude. In the old Claude Science desktop app, now closed, the Reviewer ran by itself after responses, except on the Pro plan. In Claude Science in Claude, you have two ways to get a review. You can run the Reviewer yourself from the chat's activity panel, or you can turn on auto-review. Before you enable auto-review, know that it draws down your usage faster.